While setting up Claude Desktop for a law office's third-party (3P) deployment, Hendrik picked a Microsoft 365 option in the configuration window and got a pre-filled form for a server running somewhere else. He had expected the app to run the connector itself.

He chose a remote template. In the in-app configuration window of Claude Desktop on 3P, the **Add server** menu lists built-in servers separately from remote templates. A remote template, either Box or the Microsoft 365 remote connector, only pre-fills the form for an MCP server that runs outside the app. A built-in server is bundled with Claude Desktop and runs on the user's device. To get the version that the app runs, Hendrik goes back to **Add server** and picks Microsoft 365 from the built-in list, which corresponds to the `server` value `microsoft365`.